A pharmacologist advising a start-up opens a design dossier and looks for an estimate of how long each small protein would last in the body. Finding none, he wonders whether an analysis step was left out.

The absence is deliberate. Binder-gauntlet, the skill in Anthropic's `life-sciences` repository that designs and checks de novo miniprotein binders, includes this sentence in its honest-limits language: "Pharmacokinetics is determined mainly by size and format at this scale, not by sequence; no PK is predicted here beyond the format note."

PK is short for pharmacokinetics. According to that language, at miniprotein scale it depends mainly on the size of the molecule and on its format, and not on the amino acid sequence. The dossier therefore offers only a note on format, and the pharmacologist should not expect it to compare designs by predicted PK.